Omar, an on-call engineer, is looking into why a monitoring client stopped receiving change alerts overnight. The client's logs show that it never asked to stop listening, so he needs to know what else could have ended the feed.

The client uses `subscriptions/listen`, the long-lived notification stream of the Model Context Protocol (MCP), version 2026-07-28. Client cancellation is one of three ways such a subscription ends. The second is that the server tears it down, for example during shutdown; in that case it SHOULD send a successful `subscriptions/listen` response before closing the stream. The third is that the underlying transport closes, through an HTTP timeout, a TCP disconnect, or the exit of the stdio process.

Omar checks whether the server shut down during the night, then looks for timeouts or dropped connections on the HTTP link.